A high school librarian teaches students that not every website deserves equal trust. When a colleague suggests using an AI agent to check claims, she asks how it is told to judge the references it finds.

The `/fact-check` command in the research agent of Anthropic's claude-agent-sdk-demos repository answers this in its fifth and final step, source quality evaluation. Claude is told to rate sources on four criteria. Authority is the expertise of the source. Recency is how current it is. Objectivity concerns potential bias. Corroboration is whether multiple sources agree.

A page written by an expert but years out of date would do well on authority and poorly on recency, which is the kind of distinction she teaches. The four criteria appear in `research-agent/.claude/commands/fact-check.md`, where she can show them to her class.